On Lena's server, the folder that runs her scheduled code review holds the env file with her API key and the saved session file. She wants more than one barrier between the review agent and that folder.

The Claude Cookbook scheduled repository reviewer (Claude Agent SDK, Python) gives its companion script, `scheduled_review.py`, two. The `deny_reads_outside_repo` hook, which refuses reads outside the reviewed repository, already denies reads of this service directory. The script adds a `disallowed_tools` rule as an independent second layer that blocks the `Read` tool there. Inside the recipe's `review_options` function, which builds the `ClaudeAgentOptions`, it looks like this:

```python
if service_dir is not None:
    options.disallowed_tools = [f"Read(/{service_dir}/**)"]
```

The rule exists only when `service_dir` is passed. The notebook's calls leave it unset, so if Lena copies those calls into her deployment she must pass `service_dir` herself.